**Ready-made or self-built: starting with MCP**

Whether a person wants an integration that already exists or one of their own making decides how they begin connecting AI to applications. The first need is met by Claude's Connectors, which come pre-built; the second by building a custom connection. These are the two starting paths that Anthropic's October 31, 2025 article "What is Model Context Protocol?" lays out for the Model Context Protocol (MCP).